A junior associate seconded to a client's legal team is about to run her first review with Anthropic's employment-legal plugin, from the claude-for-legal repository, and wants the legal citations checked instead of marked as uncertain.

The plugin's cold-start-interview skill advises connecting a research tool before the first review. The difference is direct: without one, Claude flags every citation as unverified; with one, it verifies citations against a current database.

How she connects it depends on where she works. In Cowork, she goes to Settings → Connectors. In Claude Code, she authorizes the tool when a skill prompts her to. Either way, the plugin tags citations by source, so she can tell which ones came from a research tool and which still need checking, and each output remains a draft for attorney review.